Members of a climbing gym ask a front-desk bot about the membership agreement all day: freezes, guest passes, cancellation. The bot's Python backend uploads the same `contract.pdf` anew for each question.

The Claude Platform Files API fits this case. The file is uploaded one time, and every later Messages API request points to it through the same `file_id`:

```python
uploaded = client.files.upload(
    file=("contract.pdf", open("contract.pdf", "rb"), "application/pdf"),
)
agreement = {"type": "document", "source": {"type": "file", "file_id": uploaded.id}}
```

Each request puts that block in the user message's `content` next to the member's question. The file persists until deleted or until its optional expiry, and a message that references an expired file fails. The upload is free, but content used in messages is billed as input tokens.

Use SDK 0.124.0 or later with no beta header. The Files API isn't available on Amazon Bedrock or Google Vertex AI.